**Q: Gallery tiles are blank. Zoom Meeting SDK, Windows, Custom UI mode. Why?**

Check whether each tile is subscribed to a participant. A gallery tile is a normal video element, created with `VideoRenderElement_NORMAL` to show one specific participant. According to the Windows Custom UI example in the partner-built Zoom plugin (anthropics/knowledge-work-plugins), normal elements need `Subscribe(userId)`, and without it they show nothing. The example takes each `userId` from the list returned by the participants controller's `GetParticipantsList()`.

```cpp
INormalVideoRenderElement* pNormal =
    dynamic_cast<INormalVideoRenderElement*>(pNormElement);

pNormal->Subscribe(userId);
pNormal->SetResolution(VideoRenderResolution_360p);
pNormal->Show();
```